To address a sluggish hook, a user of the hookify plugin can narrow the events a rule listens to. Instead of `event: all`, which triggers on all events, a rule can name a specific type:

```yaml
event: bash
```

`file` is the other specific type that the hookify README suggests for this. Its remaining advice for slow hooks is to limit how many rules are active and to avoid complex regular expressions in favor of simple patterns.